The build for a game studio's dialogue generator breaks as soon as a developer tries to attach a custom HTTP header to its Claude calls. The line looked natural for C#, with the headers set in braces straight after creating the client: `new AnthropicClient { ExtraHeaders = ... }`.

That form doesn't compile in the Claude C# SDK. `ExtraHeaders`, the dictionary of headers sent on every request, is set on `ClientOptions`, and there are two ways to apply it. One passes the options to the `AnthropicClient` constructor. The other calls `WithOptions` on an existing client, which yields a copy and leaves the original alone.

```csharp
AnthropicClient client = new(new ClientOptions
{
    ExtraHeaders = new Dictionary<string, string> { ["anthropic-workspace-id"] = "wrkspc_..." },
});

var copy = client.WithOptions(options => options with
{
    ExtraHeaders = new Dictionary<string, string> { ["anthropic-workspace-id"] = "wrkspc_other" },
});
```

A program using these forms includes `using Anthropic.Core;` next to `using Anthropic;`.